**Workflow Locking pattern**

Workflow Locking prevents concurrent execution of a Claude Code slash-command workflow by means of a lock file. The advanced-workflows reference of the command-development skill, in Anthropic's plugin-dev plugin, shows it with a start-deployment command. If `.claude/deployment.lock` exists, the command reports the running deployment, tells the user to wait or run `/deployment-abort`, and exits. Otherwise it creates the lock and proceeds.

```markdown
if [ -f .claude/deployment.lock ]; then
  ERROR: Deployment already in progress
  Started: [timestamp from lock file]

  Cannot start concurrent deployment.
  Wait for completion or run /deployment-abort

  Exit.
fi
```

A separate completion command runs `rm .claude/deployment.lock` so the next deployment can start.